`${step.name} ${call.id}` is the key under which `updateTasks` tracks work in the Claude Managed Agents (beta) TypeScript reference custom tool loop. After each streamed event the function computes which steps are needed, aborts tasks whose key has disappeared, and launches new ones without awaiting them, so calls are answered side by side. The task's `AbortSignal` is passed to `callTool` (executes the tool) and `approvedByUser` (asks the user), which should stop on abort. An aborted task's error is ignored, and any other is logged and fatal.

```typescript
start(task.signal).catch((error) => {
  if (task.signal.aborted) return;
  console.error(error);
  process.exit(1);
});
```